One-to-one DMs in Claude Tag are billed according to whether the Slack member has connected a Claude account. If the sender has connected one, the DM bills to the sender's own seat and the seat's usual limits cap it. The organization's monthly spend limit does not apply in that case. If the sender hasn't connected a Claude account, the DM bills to the organization's usage balance and is capped by the limits for each member.